Lucia, a freelance engineer, splits her week between two kinds of work. One is a stubborn concurrency bug that deserves the deepest thinking available. The other is live pairing with a client, where waiting for replies is awkward.

Claude Code 2.1.154, released May 28, 2026, brought Opus 4.8 with an option for each. Opus 4.8 defaulted to high effort, and the release pointed users to a higher level for their hardest tasks:

```
/effort xhigh
```

That level suited the concurrency bug. For the pairing sessions, the release offered fast mode on Opus 4.8 at a fraction of its previous cost: 2x the standard rate for 2.5x the speed. Lucia therefore paid double the standard rate during client calls in exchange for that speed, and left routine work at the default high effort.